Anyone submitting work to the Anthropic SDK for PHP accepts licensing terms through the act of contributing. Under the CONTRIBUTING.md of the anthropics/anthropic-sdk-php repository, making a contribution means agreeing to the license that applies to it. That license, found in the repository's LICENSE file, is the Apache License, Version 2.0.